Tool-using Messages API projects on Claude Haiku 3 or Claude Haiku 3.5 face three tool-related edits on the way to Claude Haiku 5.5. Exact comparisons against string parameters in tool calls should accept a trailing newline. The text editor tool needs its newer version, and so does code execution if it is still on `code_execution_20250522`. The targets are `text_editor_20250728` for editing and `code_execution_20250825` or later for execution.